The QuickDesign skill (anthropics/claude-plugins-community) offers three prompt tweaks for common flaws in banana edits, the Nano Banana image edits (`nano-banana-2` in its sample plan). For a severed wrist on a held object, switch to a two-hand pose ("both hands cradling the X"), which the skill says banana handles far more reliably than partially occluded single hands. For a floating prop, add explicit contact verbs ("palm wrapped around the heel, fingers gripping the toe"). For six fingers or an extra hand, add a guard clause: "exactly five fingers per hand, no extra digits, anatomically correct hands and wrists."